**Q: Which setup won in Anthropic's contextual retrieval cookbook, and by how much?**

Contextual embeddings plus Cohere reranking won. In the Claude Cookbook guide "Enhancing RAG with contextual retrieval" (September 13, 2024), that pipeline added context to each chunk before embedding and then re-scored the candidates with `rerank-english-v3.0`. On the 248-query codebase evaluation it scored 92.15% Pass@5, 95.26% Pass@10 and 97.45% Pass@20, the best of all approaches at each cutoff. Pass@k measures whether the correct "golden" chunk appears among the first k retrieved results. At Pass@10, the failure rate fell from 12.85% for baseline RAG to 4.74%. The winning pipeline was built on contextual embeddings alone and did not include the hybrid BM25 search.